About 60 lines on data handling and record keeping, about 40 on clinical monitoring and about 40 on quality assurance and quality control: these are the lengths Claude is told to aim for when drafting protocol Sections 10.9, 10.7 and 10.8 respectively. The targets come from Step 4 of the clinical-trial-protocol skill, whose reference file is `04-protocol-operations.md` in the `anthropics/life-sciences` repository that Anthropic publishes on GitHub.